The Claude API's `count_tokens` endpoint is stateless: a request is counted without reference to earlier requests. Measuring the token difference between two versions of a file therefore takes two calls, one per version. Each response carries its count in `input_tokens`, and the caller subtracts the old version's count from the new version's count to get the change.